The user profiles API on Claude Platform, which creates and manages the records that attribute traffic to end customers, isn't a HIPAA-eligible service. For that reason, protected health information (PHI) must stay out of a user profile. The rule covers the profile as a whole, so it applies to `name`, `metadata` and the fields in `external_user_details`.